**Questions and Answers on "How Anthropic's engineers turn ideas into AI agents"**

**What is this article, and who is it for?**
Written by Abby Sticha and dated December 7, 2026, it is part of Notes from the Field, a series in which Anthropic forward deployed engineers and technical deployment leads share best practices from real customer deployments. It describes how the forward deployed engineering (FDE) team takes a single agent from idea to production with customers. The stated goal is for enterprises to run the process with their own technical and business teams.

**What should a company settle before choosing use cases?**
It needs to define its AI strategy and its expected place in the AI ecosystem, with a clear ambition and with company leadership and the transformation office aligned. Ambition determines which use cases are prioritized and how near the frontier they sit. Pace determines whether the company transforms piece by piece, in multiple places at once, or even through a mirror of the organization built from the ground up in an AI-native way.

**Does the FDE team always recommend an agent?**
No. Before scoping one, it asks whether another solution would handle the work better, and it suggests starting with an existing Claude product if one covers the task. It also says that plain code is often better for fully deterministic workflows, an ML model for prediction, an OR solver for optimization, and a single API call for a one-pass classification or summarization task.

**How does an agent go live, and what follows?**
Phase 4, Go live, makes the go/no-go decision based on the evidence and finalizes go-live sign-off. Phase 5, Sustain, rolls the agent out, reduces human review as the agent earns trust, and names an owner who keeps measuring it.